Nadia logs her agent's runs for a team dashboard and needs two things from each one: the answer and what it cost. Her workaround glues together every piece of text she sees in the stream.

The Python Claude Agent SDK already separates these. `ClaudeSDKClient.receive_response()` yields four event types. `SystemMessage` holds session init metadata, `AssistantMessage` holds text or tool-use blocks, and `UserMessage` holds tool-result blocks. `ResultMessage` always comes last and carries `.result`, `.usage` and `.total_cost_usd`.

```python
messages = []
async with ClaudeSDKClient(options=options) as client:
    await client.query("Lunch with Acme, $47")
    async for event in client.receive_response():
        messages.append(event)

last = messages[-1]
print(last.result, last.usage, last.total_cost_usd)
```

Here `options` is her `ClaudeAgentOptions`. Because the ordering is guaranteed, `messages[-1].result` is the final answer, and the same object supplies the usage and dollar cost for her log.